# How to deploy the commerce-agents shopping agent on Managed Agents

These steps take the shopping agent in Anthropic's commerce-agents repository from a dry run to a session on the Managed Agents API (beta).

**1. Preview.** The deploy script resolves the agent's manifest through `commerce_common.manifest`. It is a dry run by default, so this only prints the `/v1/agents` body:

```bash
scripts/deploy_managed_agent.sh shopping-agent/managed-agents/shopping-agent
```

**2. Start the reference MCP (Model Context Protocol) server.** It wraps a `StorefrontBackend` and serves 127.0.0.1:8200/mcp, so reach it through an HTTPS tunnel or your gateway.

```bash
python shopping-agent/managed-agents/storefront-mcp-server/storefront_mcp_server.py
```

This server is the part you replace. For production, make the change in the identity section of its README.

**3. Deploy live.** With `--live`, the script uploads the five skills, creates the agent and prints its id.

```bash
export ANTHROPIC_API_KEY=<API_KEY>
export STOREFRONT_MCP_URL=https://<YOUR_HOST>/mcp
scripts/deploy_managed_agent.sh shopping-agent/managed-agents/shopping-agent --live
```

**4. Create an environment and a session.** A session needs an environment and a vault that holds the MCP server's credential. The platform pairs the vault entry with the manifest's server by URL. The environment below is a cloud one with limited networking that permits MCP servers and names your host.

```bash
H=(-H "content-type: application/json" -H "x-api-key: $ANTHROPIC_API_KEY"
   -H "anthropic-version: 2023-06-01" -H "anthropic-beta: managed-agents-2026-04-01")
curl -sS https://api.anthropic.com/v1/environments "${H[@]}" -d '{"name": "commerce",
  "config": {"type": "cloud", "networking": {"type": "limited", "allow_mcp_servers": true,
             "allowed_hosts": ["<YOUR_HOST>"]}}}'
curl -sS https://api.anthropic.com/v1/sessions "${H[@]}" -d '{"agent": "<AGENT_ID>",
  "environment_id": "<ENVIRONMENT_ID>", "vault_ids": ["<VAULT_ID>"]}'
```

**5. Talk to the agent.** Post `user.message` events to the session and read its event stream.